**How to change or restore a sub-agent seat in math-proof's siege skill**

The math-proof plugin for Claude Code ships three sub-agents for its `/math-proof:siege` skill, each filling one seat in the run. The agent list normally shows them under plugin-scoped names.

| Bare name | Plugin-scoped name |
|---|---|
| `math-proof-judge` | `math-proof:math-proof-judge` |
| `math-proof-worker` | `math-proof:math-proof-worker` |
| `math-proof-worker-deep` | `math-proof:math-proof-worker-deep` |

**To change one seat's settings:**

1. Put a copy of that sub-agent, under its bare name, in your own agents directory or the project's agents directory.
2. Start the run. The skill instructs Claude to decide names seat by seat, taking the bare name when the agent list offers it and the scoped name otherwise, so your copy is meant to win.
3. Leave the other seats as they are. Mixing bare and scoped names in one run is fine.
4. Look in state.md in the run directory, where the name used for each seat is recorded.

The orchestrating session is told never to pass a `model` argument to the Agent tool; the skill has judges and workers run on the session's own model.

**If a sub-agent is missing:** when one of the three appears under neither its bare nor its scoped name, Claude is to say that the plugin's sub-agents are not in the session's agent list and stop before round 1. The fix it gives has three parts:

1. Open `/plugin` and check that math-proof is installed and enabled.
2. Restart Claude Code.
3. Give the same `/math-proof:siege` line again.